**Is `web_search_20260209` simply off limits on models without programmatic tool calling?** A teammate told me we'd have to drop back to the 2025 version.

You can keep it, provided you add one field. The `_20260209` versions of the Claude API's web search and web fetch tools default to being called only from a code execution container. On a Claude model that lacks programmatic tool calling, they require direct calling instead:

```json
{
  "type": "web_search_20260209",
  "name": "web_search",
  "allowed_callers": ["direct"]
}
```

Leave that line out on such a model and the request fails with a validation error telling you to set it. Setting `["direct"]` also disables dynamic filtering, because the tool then skips the internal code execution step that the filtering depends on.